The Model Context Protocol (MCP) Contributor Ladder gives equal weight to seven kinds of work: code, specification text, documentation, triage, security work, community work and moderation. This equal counting holds for every role on the ladder. A contributor's documentation or triage work therefore counts as much as code does when that person is considered for Member, Maintainer or any other role.